**Which URL and credentials does a Claude file upload need?**

The beta Upload File method is reachable on four platforms. The multipart body is the same in each example, while the address and the authentication change.

**Claude API.** Send the API key as a bearer token to `api.anthropic.com`.

```bash
curl https://api.anthropic.com/v1/files \
    -H 'Content-Type: multipart/form-data' \
    -H 'anthropic-version: 2026-10-21' \
    -H "Authorization: Bearer $ANTHROPIC_API_KEY" \
    -F 'file=@/path/to/file'
```

**Claude Platform on AWS.** The region is part of the host name, and the workspace ID goes in a header.

```bash
curl https://aws-external-anthropic.$AWS_REGION.api.aws/v1/files \
    -H 'Content-Type: multipart/form-data' \
    -H 'anthropic-version: 2026-10-21' \
    -H "Authorization: Bearer $ANTHROPIC_AWS_API_KEY" \
    -H "anthropic-workspace-id: $ANTHROPIC_AWS_WORKSPACE_ID" \
    -F 'file=@/path/to/file'
```

**Google Cloud (Anthropic managed).** Both the project and the workspace ID sit in the URL path, and gcloud prints the access token that serves as the bearer token.

```bash
curl https://claude.googleapis.com/v1/projects/$ANTHROPIC_GOOGLE_CLOUD_PROJECT/locations/global/workspaces/$ANTHROPIC_GOOGLE_CLOUD_WORKSPACE_ID/invoke/v1/files \
    -H 'Content-Type: multipart/form-data' \
    -H 'anthropic-version: 2026-10-21' \
    -H "Authorization: Bearer $(gcloud auth application-default print-access-token)" \
    -F 'file=@/path/to/file'
```

**Microsoft Foundry.** The resource name forms the subdomain, and an `api-key` header takes the place of `Authorization: Bearer`.

```bash
curl https://$ANTHROPIC_FOUNDRY_RESOURCE.services.ai.azure.com/anthropic/v1/files \
    -H 'Content-Type: multipart/form-data' \
    -H 'anthropic-version: 2026-10-21' \
    -H "api-key: $ANTHROPIC_FOUNDRY_API_KEY" \
    -F 'file=@/path/to/file'
```

Upload File defines three optional headers: the strings `anthropic-version` and `anthropic-workspace-id`, and `anthropic-beta`, which takes an array of AnthropicBeta values. All four commands set `anthropic-version` to `2026-10-21`. Only the AWS command sends `anthropic-workspace-id`, and none of the four sends `anthropic-beta`. Microsoft Foundry is the single platform of the four whose command does not use a bearer token.